**Q: A teammate copied the Vertex AI feature list into the planning notes for our Claude Models on Google Cloud (Anthropic managed) project. Same cloud, same features, right?**

No, that list describes a different platform. Two Claude offerings carry the Google Cloud name. Claude Models on Google Cloud (Anthropic managed) is operated by Anthropic. Claude on Google's Vertex AI is the other one, and the docs label it "Claude Models on Google Cloud (Google managed)". Only the words in parentheses tell them apart.

What Vertex AI supports does not carry over to the Anthropic-managed platform. Server-side `fallbacks` shows the gap: Vertex AI doesn't support it, while the Anthropic-managed platform has it in beta. Rebuild the notes from first-party Claude API availability, then apply the Anthropic-managed platform's own exceptions.